An educator who practices with a chatbot other than Claude.ai can still do the hands-on work in Claude Academy's course on teaching AI fluency. Claude.ai appears in the examples, and any chatbot serves for practice. Access to an AI chat tool is recommended, as is being actively responsible for teaching or for developing curriculum. These are the recommendations for learners taking Teaching AI Fluency.